`zoom_events_hub` and `zoom_events_hubs` both appear as prefixes in Zoom's classic OAuth scopes for Zoom Events hubs, according to the Zoom plugin's reference in Anthropic's knowledge-work-plugins repository. The singular form belongs to the write scopes, `zoom_events_hub:write` and `zoom_events_hub:write:admin`, which cover the APIs for creating a new hub host and removing a hub host. The plural form belongs to the read scopes, `zoom_events_hubs:read` and `zoom_events_hubs:read:admin`, which cover List hubs, List hub Hosts and List hub videos.